Someone who opens a repository or sees a published package name should be able to tell that the Model Context Protocol (MCP) work behind it is experimental. A clear statement of status, for example in the README, and package names that signal the same thing are therefore required of every `experimental-ext-` repository. Labeling is not the only condition: no experimental MCP extension may exist without being tied to either a Working Group or an Interest Group.